**What technical pieces does an agentic coding tool actually need for a long modernization project?**

Anthropic's Code Modernization Playbook identifies three essential technical components of an effective agentic coding solution. First come memory systems, which maintain context across long-running projects. Function capabilities are the second, used for executing complex transformations. The third is the ability to connect to many tools through open standards, and the playbook's example is the Model Context Protocol (MCP). According to the playbook, these components work together to ensure successful modernization outcomes. It groups them under advanced features, one of the capabilities it recommends assessing when choosing a tool for legacy code.